**Glossary of versioning terms for the Anthropic Python SDK**

**API version.** The version of the Claude API that a request uses, identified by a date such as `2026-10-21`. All requests to the Claude API have one.

**SDK version.** The release number of the `anthropic` Python package, for example 2.0.0. It is a separate number from the API version, though the two are linked through the major version.

**Major version.** The first part of the SDK's release number. It fixes the API version for your requests: the SDK uses whichever API version was current on the release of that major version.

**SemVer.** Semantic versioning, the convention that the package generally follows. The word "generally" matters here, because the SDK makes exceptions.

**Minor version.** The second part of the release number. In this SDK a minor release is not certain to be fully backward compatible, since three categories of incompatible change are allowed in it.

**Permitted incompatible changes.** The three categories are changes confined to static types that leave runtime behavior working, changes to technically public internals that are not intended or documented for external use, and changes not expected to affect the vast majority of users in practice.

**Technically public internals.** Parts of the library that Python code can reach but that are undocumented or not meant for use outside the SDK. An application that relies on them can stop working after a minor upgrade, because the versioning policy does not require a major release to change them.